**Q: I've been programming for fifteen years and don't need basics explained. I assume the Explanatory Output Style plugin mostly pads Claude's answers with general programming lessons?**

That assumption is mistaken. The Explanatory Output Style plugin, listed in the Claude marketplace, aims its insights at your own code and not at generic programming concepts. The educational points that Claude adds cover three areas: implementation choices specific to your codebase, pattern conventions, and design trade-offs. They come as 2-3 key points in a distinctive insight box while you work. Responses do carry more text, though, and the plugin's listing notes that this additional instructional output increases token usage.